**When a teacher names no text for an ELA lesson**

A teacher may request an English language arts lesson plan without naming the text that students will study. In that case Claude is told to pick one that fits both the grade and the standard. Two routes are allowed: Claude's training knowledge, or the Knowledge Graph lesson-materials call described in `learning-commons-kg.md`. Because the pick is Claude's own, it has to be marked in Section 1 with the tag [suggested]. The rule on anchor text selection appears in `references/ela.md` of the Claude for Teachers skill `k12-lesson-plan-creation`.